**What code in a Claude Design preview can't touch**

A person's Claude account, their login, and the editor are all out of reach for the code running in a Claude Design project preview. The reason is where previews run: in a sandboxed iframe hosted on a separate content domain operated by Anthropic. That arrangement also helps hold one project's preview apart from another's, and it is called preview sandbox isolation.